A `NameError` on `AwsClient` in Ruby code for Claude Platform on AWS comes from the capitalization: the class is spelled `Anthropic::AWSClient`. Two gems are needed, both installed by `gem install anthropic aws-sdk-core`. If `AWS_REGION` and `ANTHROPIC_AWS_WORKSPACE_ID` are set in the environment, a plain `Anthropic::AWSClient.new` is enough. Otherwise both values go to the constructor:

```ruby
Anthropic::AWSClient.new(aws_region: "...", workspace_id: "...")
```